The environment ID and environment key are the two settings that every self-hosted Claude Managed Agents (beta) worker needs. The ID chooses the environment whose queue the worker serves, and the key authenticates the worker to that queue. The `ant` CLI accepts them as the flags `--environment-id` and `--environment-key`, and it also reads them from `ANTHROPIC_ENVIRONMENT_ID` and `ANTHROPIC_ENVIRONMENT_KEY` on the worker host.

```bash
ant beta:worker poll --environment-id "$ENV_ID" --environment-key "$ENV_KEY"
```